**The tunnel client talks to Anthropic, so I figured it holds the TLS key. Which container gets which secret?**

The key goes to the proxy instead. In the reference Compose file for a Claude Enterprise MCP tunnel, `./data/tls.crt` and `./data/tls.key` are mounted as files only into `mcp-proxy`, and `./data/connect-token` only into `tunnel-client`. Each is a read-only bind mount with `create_host_path: false`:

```yaml
# mcp-proxy
- {type: bind, source: ./data/tls.crt, target: /data/tls.crt, read_only: true, bind: {create_host_path: false}}
- {type: bind, source: ./data/tls.key, target: /data/tls.key, read_only: true, bind: {create_host_path: false}}
# tunnel-client
- {type: bind, source: ./data/connect-token, target: /etc/tunnel-client/connect-token, read_only: true, bind: {create_host_path: false}}
```

Beyond the certificate and key, `mcp-proxy` mounts only its config file, `./config/mcp-proxy.yaml`. The list is short because the proxy must not read the certificate authority (CA) key or the connect token.